**Our cluster only takes plain manifests. Can the Claude Enterprise MCP tunnel be deployed with no Helm release and no Argo CD?**

Yes. Render the chart to `rendered.yaml` with `helm template`, review the file, and apply it with `kubectl` or Kustomize. Then watch the rollout:

```bash
kubectl apply -f rendered.yaml
kubectl -n mcp-tunnel rollout status deployment/mcp-tunnel
```

This route has a condition: `kubectl apply` and Kustomize need the **Your own server certificate** option. Under that option, you create a dedicated certificate authority, issue the proxy's server certificate from it, and store the certificate in the `tunnel-tls` Secret. The deployment runs no setup component and no renewal job, so you renew the certificate before it expires.